`KEEP_TURNS` in this Python keep-tail compaction loop (Claude Messages API, beta) counts whole turns, each being one `user` message plus its reply:

```python
split = -2 * KEEP_TURNS
older, recent = history[:split], history[split:]
```

Because every turn spans two messages, `recent` begins with a `user` message and the cut lands right after a reply. `older` is summarized, and `recent` is sent verbatim after the summary block. For thinking blocks returned to a model with preserved thinking, this placement meets the cut-position condition. It is only one of the conditions for kept thinking, and all must hold for that thinking to stay valid.